**Creating, changing and archiving deployments in the Claude API beta**

Setting up a deployment in the Claude API beta starts with `POST /v1/deployments`, and `GET /v1/deployments` returns the list of them. After that, the deployment's ID goes into the path. A client reads it with `GET /v1/deployments/{deployment_id}`, changes it with `POST /v1/deployments/{deployment_id}`, and archives it with `POST /v1/deployments/{deployment_id}/archive`. The beta reference labels these five calls Create Deployment, List Deployments, Get Deployment, Update Deployment and Archive Deployment.